On his first week as a cloud administrator at a publishing firm, Dmitri is asked which of the company's buckets have been registered with the Claude API, and then to look more closely at the one added most recently.

Two read endpoints in the Claude API's External Storage beta cover this. External Storage is a bucket in the organization's own cloud account that has been registered with the API.

```
GET /v1/organizations/external_storage
GET /v1/organizations/external_storage/{external_storage_id}
```

The first, List External Storage, returns the organization's External Storage ordered newest first, so the latest registration is at the top. The second, Get External Storage, takes an `external_storage_id` in the path and returns that one External Storage in the organization. Dmitri lists first and then gets the entry he was asked about.